**Our monorepo is full of other teams' CLAUDE.md files that have nothing to do with my work. Can Claude Code skip them?**

It can, through `claudeMdExcludes`. By default Claude Code loads every CLAUDE.md it finds; this setting lists ones to leave out when memory loads. Give it an array of strings, each a glob pattern or an absolute path. Matching is done against absolute file paths.

```json
{
  "claudeMdExcludes": ["**/vendor/**/CLAUDE.md"]
}
```

The key can go in user, project, local or managed settings. Its reach has one limit: it excludes only user, project and local memory files. A managed policy CLAUDE.md from your organization can't be excluded.